People who linked a claude.ai account under the earlier Claude in Slack don't lose that link when their workspace moves to Claude Tag. Channels change over to one identity shared by the team, but the personal connection remains in use in one place. Running on the individual's own account, just as before the switch, are one-to-one direct messages (DMs) with Claude.